A DevOps engineer has an agent that summarizes system logs, and she fears a password could slip into a summary, either plainly or in disguised form. She wants a first step and a next step.

Anthropic's guide "Zero Trust for AI agents" gives both under output filtering. At the Foundation tier, its minimum level, outputs are scanned for patterns matching PII (personally identifiable information), credentials and sensitive business data. Detected sensitive content is blocked or redacted, and filtering events are logged.

The Enterprise tier, which the guide says most organizations should aim for, is semantic analysis of outputs before delivery. It analyzes what an output means rather than just matching patterns. That level aims to detect attempts to encode sensitive data and to identify outputs that might enable social engineering. Her plain-text password belongs to the first step, and the disguised one to the second.